**Which role should carry a file you give Claude?**

The `user` role. An integration that seeded a conversation by attaching reference material to a Claude turn gets a 400 error on Claude API version `2026-10-21`, which refuses a `document` block sitting directly in an `assistant` message. Moving the block to a `user` message resolves it. There is no need to strip web fetch tool results from the history: a document contained within another block, as in those results, remains valid.